**Cowork in the cloud and Enterprise roles**

**Cowork in the cloud**, the switch for Cowork sessions that run on Anthropic's infrastructure, is off by default on Claude Enterprise plans where **Chat** and **Cowork** are separate options. Once an owner turns it on, every member with the User, Admin, Owner, or Primary Owner role has it. Members whose role is set to **Custom** are handled differently: they get it only if one of their custom roles includes the Cowork in the cloud capability.